Museum staff testing an exhibit-caption writer see whole event objects scrolling past in the terminal when all they want is the caption wording. The Java tool prints everything that arrives from its Claude Managed Agents session without looking inside.

The agent's words travel in agent message events, which hold a list of content blocks. In the Anthropic Java SDK, confirm the kind of event with `isAgentMessage()`, then walk the blocks and print the text ones:

```java
if (event.isAgentMessage()) {
    event.asAgentMessage().content().forEach(block ->
        block.text().ifPresent(textBlock -> System.out.print(textBlock.text())));
}
```

There are two `text()` calls. The first, `block.text()`, yields a text block only when one is present, hence `ifPresent`. The second, `textBlock.text()`, returns the string to display. This branch goes in the loop over the stream from `client.beta().sessions().events().streamStreaming(session.id())`; direct for-each iteration needs SDK 3.3.0 or later.